**Q: I have a day to figure out which effort setting our Claude support-ticket agent should use. What's the procedure?**

Pull a sample of your real traffic and run it at two or three levels of the effort parameter, which controls how much the model thinks, calls tools, and verifies itself. Give every level its own session. A change to top-level effort in the middle of a session invalidates the prompt cache, which distorts the cost comparison between levels.

Plot score against cost for each level and keep that curve. It should exist before anyone adds a second model, because a multimodel strategy has to beat what a single model achieves across its effort levels.